Tier 1 of the task audit in Anthropic's eval-audit-and-sweep skill consists of programmatic checks over an eval's full task set. The skill has Claude consider writing a short script that loads every task and reports the exact- and near-duplicate rate, label or category balance, prompt-length and expected-answer-length distributions (when applicable), schema validity and missing-field counts, and any obviously malformed rows. Storage formats vary per eval, so two or three rows are inspected first and the script is coded to whatever schema they show. The skill describes these checks as cheap and exhaustive.